# Worked Example: Four Requests Through `ensureAuthorized`

The in-client OAuth example in the `zoom-apps-sdk` skill of the partner-built Zoom plugin (`anthropics/knowledge-work-plugins`) auto-refreshes tokens with this backend middleware:

```javascript
async function ensureAuthorized(req, res, next) {
  if (!req.session.tokens) {
    return res.status(401).json({ error: 'Not authorized' });
  }

  // Refresh if expiring within 5 minutes
  if (req.session.tokens.expires_at < Date.now() + 300000) {
    try {
      await refreshTokens(req);
    } catch (error) {
      return res.status(401).json({ error: 'Token refresh failed' });
    }
  }

  next();
}
```

Its helper, `refreshTokens(req)`, posts the stored refresh token to `https://zoom.us/oauth/token` with `grant_type: 'refresh_token'` and writes the new tokens back to the session.

**Request 1: an empty session.** With nothing in `req.session.tokens`, the function stops at its first check and answers HTTP 401 with `{ error: 'Not authorized' }`. It attempts no refresh.

**Request 2: 30 minutes of life left.** Here `expires_at` lies later than `Date.now() + 300000`, so the refresh block is skipped and `next()` runs.

**Request 3: 2 minutes of life left.** Two minutes falls inside the 5-minute window, which the code expresses as 300000 milliseconds. The middleware awaits `refreshTokens(req)`, and once that succeeds it calls `next()`. A token that has already expired meets the same condition and follows the same path.

**Request 4: 2 minutes left, and the refresh throws.** The `catch` block returns HTTP 401 with `{ error: 'Token refresh failed' }`, and `next()` is never reached.

Requests 1 and 4 share a status code, so only the `error` string in the response body tells a missing session token apart from a failed renewal.